Highly regulated customers in financial services and healthcare bring compliance requirements to a marketing vendor. Meeting them across multiple cloud providers was possible for one startup because Claude is available on AWS, Azure and GCP, a point that strengthened its choice of model. That startup is Gradial, which, as Anthropic's customer story reports, runs Claude through cloud providers as well as directly.